The Code w/ Claude 2026 session "Era Online: Resurrecting a 1999 MMORPG with Claude Code" describes a revival carried out in three steps. The person behind the project let Claude explore the original Visual Basic 6 game first. Claude then built its own tools, and after that it ported the multiplayer online role-playing game to a modern stack. According to the session description, the port went ahead "with remarkably little friction."